**Reducing errors on a complex task for Claude**

When a single prompt asks Claude to carry out every part of a complicated job at once, errors are more likely than when the parts are handled one at a time. Splitting the job lets the model concentrate fully on each smaller piece, and the results become more accurate and more consistent. Reference answers in Anthropic's Claude Cookbook RAG (retrieval augmented generation) guide of July 2, 2024 describe this as general advice, without naming a model version. The technique is called chaining prompts.